Evaluation runs, backfills and scheduled jobs share a trait: they are unattended, with no user waiting for the reply. For Claude API agent work of this kind, prompt caching is the biggest saving that costs no output quality. Next in size comes batch processing, which halves the price of every token in exchange for asynchronous delivery. It does not apply to Managed Agents sessions.